`installerOptions` is a constructor option that the Zoom Rivet multi-client example, in the Zoom plugin of Anthropic's knowledge-work-plugins repository, gives only to `TeamChatClient`. It holds two fields: `redirectUri`, set from `RIVET_REDIRECT_URI`, and `stateStore`, set from `RIVET_STATE_STORE_SECRET`. The `ChatbotClient` in the same app is constructed without it.

```javascript
const teamchatClient = new TeamChatClient({
  clientId: process.env.RIVET_CLIENT_ID,
  clientSecret: process.env.RIVET_CLIENT_SECRET,
  webhooksSecretToken: process.env.RIVET_WEBHOOK_SECRET_TOKEN,
  installerOptions: {
    redirectUri: process.env.RIVET_REDIRECT_URI,
    stateStore: process.env.RIVET_STATE_STORE_SECRET,
  },
  port: TEAMCHAT_PORT,
});
```